**Q: In our Claude Compliance API reports I translate a null previous value as "off". I'm doing the same for the setting about Claude trying CAPTCHAs in its browsers. That's right, isn't it?**

Not for that setting. The update you mean is `browser_captcha_attempts_enabled`, found in the `updates` array of a `ClaudeOrganizationSettingsUpdated` activity from `GET /v1/compliance/activities`. It records a change to the setting that lets members have Claude try to get through websites' CAPTCHAs and other human checks in its browsers. Values are boolean or null, and here a null `previous_value` means the setting had not been set for the organization, so the default applied. Label it "not set, default applied" in your report. The "reads as off" meaning belongs to a different update, `member_usage_ring_enabled`.